**Briefing: the Superpass plugin in the Claude marketplace**

Superpass is a plugin listed in the Claude marketplace at https://claude.com/marketplace/plugins/superpass. It covers one narrow subject: it tells a person where the chip is in their passport or ID card and how to read that chip with an iPhone. The listing's tagline is "Where the chip is in your passport or ID card, and how to read it with your iPhone."

**Maker.** The listing names the maker as "system operator". That phrase is the developer name shown after "Made by".

**Developer tier.** Superpass has the Verified developer tier. The marketplace defines this tier in terms of the developer: verified plugins come from developers whose identity Anthropic has verified. For Superpass, the label therefore means that Anthropic has verified the identity of system operator.

**Contents.** Two components are listed under "What's included":

1. Superpass, a connection to mcp.superpass.me. This component has the same name as the plugin as a whole.
2. superpass-passport, a second component listed under its own name.

**Adding it.** The listing page has an "Add to Claude" link, which opens in a new tab.